**Exercise with solution: two teams sharing the Claude Message Batches queue**

*Setup.* An organization on the Build tier uses the Message Batches API. A batch request is one item inside a Message Batch. The search team submits two batches of 100,000 requests for Claude Haiku 4.5. The support team then submits 80,000 requests for Claude Sonnet 4.6 and has another 50,000 ready. Nothing has finished yet.

1. Could the search team have sent its 200,000 requests as one batch?
2. Does the second support batch fit?
3. Does using two models double the allowance?
4. What if the organization outgrows Scale?

*Solution.*

1. No. One Message Batch holds up to 100,000 batch requests on Start, Build, and Scale alike.
2. Not yet. The processing queue limit counts individual batch requests, and Build allows 300,000 at a time (Start allows 200,000 and Scale 500,000). The queue holds 280,000, so 50,000 more would make 330,000. A request occupies the queue until the model has successfully processed it, so at least 30,000 must be processed first.
3. No. Message Batches rate limits are shared across all models. That covers the requests per minute limit to all API endpoints too, which is 2,000 RPM on Build, against 1,000 on Start and 4,000 on Scale.
4. It contacts sales through the Rate limits page in the Claude Console (`platform.claude.com/spending/rate-limits`). Organizations on Claude Platform on AWS or Claude Models on Google Cloud (Anthropic managed) use **Request higher limits** on that page instead, if it appears.